A wholesale distributor lets sales staff ask Claude to generate purchase orders through a slow internal MCP tool. Now and then a call dies midway at no predictable hour. Someone sends it again, and occasionally two orders appear.

Such interruptions are expected with an MCP tunnel in Claude Enterprise. The tunnel client's connections close routinely, at any time of day, and any call in progress at that moment can fail. The member or Claude then has to send the failed call again. The longer a call runs, the greater its risk of being interrupted.

The fix belongs in the tool: make long-running tools safe to call more than once. The distributor's developer could have the order tool recognize a repeated request by the firm's own order reference and return the existing order instead of creating another.